A user who asks Claude what to do today, or what is on their list, can receive a daily or weekly plan drawn from their GoHighLevel tasks. Overdue items, today's items and later ones are arranged in a sensible order, and every task appears together with its customer. The Task Manager for GoHighLevel plugin produces this plan through a skill called plan-my-day.